**Q: My backend makes several Zoom API calls in a row. I'm assuming that getting past the first one doesn't mean the token is good for all of them. Right?**

That assumption is right. The Authorization Patterns reference in the Zoom plugin for Claude (in the anthropics/knowledge-work-plugins repository) says that when multiple Zoom API calls are chained, each step may require different scopes and permissions. A scope is a named permission carried by an OAuth token, such as `meeting:read` or `meeting:write`. Because the requirements can change from one call to the next, the reference provides patterns for validating authorization at each step before proceeding to it. These patterns are meant for your own application's backend.